The OTLP/HTTP receiver in an OpenTelemetry Collector listens on port 4318 by default. The Claude API delivers spans only to an OTLP/HTTP endpoint at an HTTPS URL on port 443, so a Collector with default settings can't serve as a Claude telemetry destination (the configured endpoint that receives Claude spans). There are two fixes. You can set the receiver itself to accept HTTPS on port 443, or you can put a load balancer or reverse proxy in front of the Collector.